**`last_sync_ended_at` moved forward overnight, though `sync_status` says `failed_auth`. Contradiction?**

Both values are correct. On a marketplace object in the Claude Enterprise Plugins API, `last_sync_ended_at` is the time the most recent synchronization attempt finished, whatever its outcome. A failed attempt advances it just as a successful one does, and `sync_status` tells you which kind it was.

Two other cases are worth handling in your code. For a connected repository that has not synchronized yet, the field holds the time the marketplace was created, so a timestamp does not prove that an attempt ran. For a marketplace that is not synchronized, such as one whose `source` is `manual`, the field is `null`.